**Detecting model fallback in self-hosted Claude Managed Agents**

Model fallback, available with the `anthropic` inference provider, has another Claude model answer a request that a safety classifier declined. Self-hosted Claude Managed Agents emits no event when this occurs, so watching events will not reveal it. The evidence is in the session: retrieve it, and if a fallback model produced the latest reply, the model ID shown is the fallback model's instead of the agent's own.